While generating rules summaries for 7,000 board games, a hobby site's import script crashes on a handful of entries. It tries to read Claude's text and finds none there. The developer also wonders whether those attempts cost money.

In the Message Batches API, which runs large sets of Messages requests asynchronously, a request that fails gets the result type `errored`. Invalid requests and internal server errors are among the possible causes. Three things hold for such a result: no message was created, the request isn't billed, and `result.error` is set to the API's standard error shape.

The script should therefore look at the result's `type` before it reaches for any text. For an `errored` entry it can log the `custom_id`, the unique label given to that request at creation, along with the contents of `result.error`.